Show notes for a podcast network's back catalogue are finished, the session is idle, and no job is still going. Tomás wants to see the plan that the agent wrote, and he worries that a vague request could kick off the whole batch again.

The plan is a dynamic workflow in Claude Managed Agents (beta): a workflow written by the agent, from which it starts a run. Since the API doesn't return it, he sends a `user.message` that asks for a verbatim print and forbids a new run. In the TypeScript SDK:

```typescript
await client.beta.sessions.events.send(session.id, {
  events: [{ type: "user.message", content: [{ type: "text",
    text: "Print the workflow that you started the run with, word for word, in one code block. Do not start another run." }] }],
});
```

This is a paid turn. The reply is the agent's copy, so he compares its phase names with the run's `workflow_run.created` event.